A market-research firm uses Claude on Google Cloud's Agent Platform in two ways: analysts chat with it during the day, and a nightly job tags thousands of survey answers through batch prediction. The data engineer assumes that once encrypted copies start landing in the firm's buckets, both workloads will be included.

That assumption fails for Enterprise Frontier Safeguards (EFS), the beta feature that stores those copies in Cloud Storage. EFS on Google Cloud's Agent Platform does not cover batch prediction, so the nightly tagging job is outside it.

The daytime chat is not automatically included either. EFS covers only the endpoints and models that the setup guide lists, and that guide comes from the Anthropic account team. The engineer should compare each endpoint and model that the analysts' tool calls against the guide's list, and treat anything unlisted as uncovered.